**The Activity tab for a Claude Code self-hosted environment**

The **Activity** tab of an environment, found on the **Cloud environments** admin page at claude.ai/admin-settings/cloud-environments, is where to check backlog for a fixed fleet of Claude Code self-hosted runners. It fills a gap in the Prometheus metrics: runners don't export a queue-depth series, and the `orchestrator_*` series exist only on environments that run the on-demand orchestrator. Self-hosted environments, which execute Claude Code cloud sessions on your own hosts, are in public beta on Team and Enterprise plans.